An AI agent built on the Claude API can lose track of an early instruction when compaction swaps its older messages for Claude's summary of them. Suppose an agent spends hours moving a codebase to a new library version and was told at the start to leave the payments folder alone. The summary may drop that rule. If Claude wrote the rule to a file stored apart from the conversation, it survives and can be read again. The feature that gives Claude such note files is the memory tool.